**Q: I want to take in a Zoom meeting's transcript while people are still talking. That's real time, so would the Zoom plugin use its websockets skill?**

It would use `zoom-rtms`. In the partner-built Zoom plugin in Anthropic's knowledge-work-plugins repository, the Query Routing Playbook routes live audio, video or transcript stream ingestion to `zoom-rtms`, the skill for the real-time media and transcript pipeline. The `zoom-websockets` skill is the route for a different signal, the need for a lower-latency event stream, and it covers persistent real-time event transport. The playbook's sample request for a Linux bot that streams a transcript follows this rule and assigns the live transcript and media stream to `zoom-rtms`.